**Structured outputs and citations are mutually exclusive in the Claude API**

Structured outputs constrains a Claude response to a strict JSON schema, and it cannot be used together with citations. The API returns a 400 error when a request meets both of these conditions:

- Citations are enabled on any user-provided `document` or `search_result` block.
- The request includes `output_config.format` or the deprecated `output_format` parameter.

The conflict is structural. Citations need citation blocks interleaved with the text output, and strict schema constraints do not permit that.